Sofia is a platform engineer who wants the Zoom token service and its cache to come up together, without starting each container by hand. The Zoom plugin's S2S (Server-to-Server) OAuth with Redis example, in anthropics/knowledge-work-plugins, supplies a version '3.8' `docker-compose.yml` with two services:

```yaml
# docker-compose.yml
version: '3.8'
services:
  redis:
    image: redis:7-alpine
    ports:
      - "6379:6379"
  
  app:
    build: .
    ports:
      - "8080:8080"
    environment:
      - ZOOM_ACCOUNT_ID=${ZOOM_ACCOUNT_ID}
      - ZOOM_CLIENT_ID=${ZOOM_CLIENT_ID}
      - ZOOM_CLIENT_SECRET=${ZOOM_CLIENT_SECRET}
      - REDIS_URL=redis://redis:6379
    depends_on:
      - redis
```

The `redis` service runs `redis:7-alpine` on port 6379. The `app` service is built from the current directory, listens on port 8080 and depends on `redis`. Sofia supplies the three Zoom credentials through her environment, while `REDIS_URL` is set in the file to `redis://redis:6379`, whose host matches the name of the Redis service.